**Q: Where does Benjamin Torralbo hope to take MaestrIA after the hackathon?**

As of June 2026, he wanted his home repair app MaestrIA to grow into new builds, hardware-store integration, formal budgets, contracts, reviews and a certification system. The longer aim is for each trade to have its own Maestro Mayor, the title his carpenter father is certified under, encoded inside. That includes carpenters, architects, plumbers, electricians and masons. Benjamin said the software can help 280,000 more maestros like his father in Chile. His prize credits from the Built with Opus 4.7 Claude Code hackathon go toward developing the app, digitizing his father's company as a live pilot, and his own technical growth.